`auto_mode_unchecked` is an optional field on `SDKPermissionDenial`, the TypeScript Agent SDK's record of a denied tool use. It explains why Claude Code's auto mode denied the call without a verdict from its safety check. The value `"no_check_in_session"` says that the check doesn't run for the session. The value `"no_verdict"` says that the check gave no verdict on this particular call. Agent SDK v0.3.337 or later is required for the field.

```typescript
auto_mode_unchecked?: "no_check_in_session" | "no_verdict";
```